Speed matters for a pharmacy's stock-check kiosk, so its developer switched off the reasoning step on Claude Sonnet 5 by sending `thinking: {type: "disabled"}` to the Claude API. Since then, the kiosk sometimes replies without calling the inventory lookup tool at all.

The two things are linked. When thinking is off, Claude Sonnet 5 is less inclined to use tools or to consider searching. An application that depends on tool calls while thinking is disabled should push for them explicitly in the system prompt. The kiosk's version could read:

```text
Whenever a customer asks whether a product is in stock, call the inventory lookup tool before you answer.
```

The other route is to leave out the `thinking` field, since Claude Sonnet 5 then runs adaptive thinking by default. Teams that ran Claude Sonnet 4.6 without thinking can try thinking on at a lower effort level.